**Q: Our tenant already has Organization instructions. If I write some for my own organization, Claude gets both sets, right? And when do edits kick in?**

Claude does not get both. In Claude for Government, **Organization instructions** (the Claude behavior setting on the **Config** page that guides Claude's responses in every product) can be set at the tenant level and at the organization level. Instructions set at the organization level replace the tenant's instructions for that organization rather than adding to them. If you want tenant guidance to keep applying, include it in your organization's text. A change takes effect from each member's next message.